Before wiring up a team chat bot that answers partners' integration questions, a developer wants a realistic sample to design the "view source" card around. The bot sends its API guide to the Claude Messages API as one `search_result` block with citations enabled and three text blocks: authentication (index 0), rate limits (index 1) and error handling (index 2).

When Claude's answer draws on the rate limits passage, the citation is:

```json
{
  "type": "search_result_location",
  "cited_text": "Rate Limits: The API allows 1000 requests per hour per key.",
  "source": "https://docs.company.com/api-guide",
  "title": "API Documentation",
  "search_result_index": 0,
  "start_block_index": 1,
  "end_block_index": 2
}
```

The card can show `title`, link to `source` and quote `cited_text`. A `search_result_index` of 0 means the first search result in the request. The range from 1 to 2 has an exclusive end, so it covers the second block alone, with no text from authentication or error handling. The field `title` is typed as a string or null.